Byte-identical means that nothing differs between two Claude API requests, down to the last character. A prompt-caching test built on that condition picks a single request typical of the application's traffic and submits it two times, using the stack that the project already runs on. The usage meters then show whether the repeat was read from the cache. A scratch script of this design is called a cache probe; its calls consume billed tokens, and the project's tools may run during them.